**Glossary of citation terms in the Claude Messages API**

Citations are the passages Claude returns as support for claims about documents in a request. The entries below define the vocabulary.

**`source`.** The part of a `document` block that holds its content. Only text found here can be cited.

**`title` and `context`.** Optional fields that the model receives but never cites. Because `title` is limited in length, metadata belongs in `context`, written as text or stringified JSON.

**`char_location`.** The citation type for plain text documents. An example for the text "The grass is green. The sky is blue.":

```json
{
  "type": "char_location",
  "cited_text": "The sky is blue.",
  "document_index": 0,
  "document_title": "My Document",
  "start_char_index": 20,
  "end_char_index": 36
}
```

**Character index.** A position counted from 0. The end is exclusive, which is why the preceding sentence runs from 0 to 20 and this one can begin at 20.

**`document_index`.** The position of the cited document among all document content blocks in the request, counted from 0. The numbering spans every message and does not reset at a new one.

**Page number.** The location used for PDFs, and the only one counted from 1. The end page is exclusive.

**Content block index.** The location used for custom content documents, whose blocks you supply yourself. It is a 0-based position in that document's `content` list, again with an exclusive end.

**`cited_text`.** The quoted passage, included for convenience. The model internally emits citations in a standardized format that is then parsed into this text and the location indices. The field is not counted as output tokens, and it is not counted as input tokens when you send it back in a later turn.